**Bringing cross-channel journey data into agents, workflows and applications**

To feed cross-channel journey data into an AI agent, a workflow or an application, a user can query metrics, dimensions and segments programmatically. Such queries also let the user "build analysis pipelines that match your own methodology", in the words of a Claude marketplace listing. That listing makes these claims for the Adobe Customer Journey Analytics plugin, which draws its data from the Adobe product of the same name.